**What SDK schema transformation does to `minimum: 100`**

SDK schema transformation for Claude structured outputs gives Claude a simplified version of the developer's JSON schema. Take an integer field declared with `minimum: 100`. In the schema that the helper sends, the field is a plain integer with no `minimum` keyword, and the SDK has added the text `{minimum: 100}` to the field's description. Most SDK helpers work this way; the Java SDK does no such transformation.